Four steps take a Ruby program from a raw sales lead to typed data using Claude API structured outputs: describe the fields in a class, build a client, send the message with that class as the format, and read the parsed result.

```ruby
class ContactInfo < Anthropic::BaseModel
  required :email, String
  required :plan_interest, String
end

client = Anthropic::Client.new
lead = "sam@example.com wants pricing for the Enterprise plan."

message = client.messages.create(
  model: Anthropic::Model::CLAUDE_OPUS_5_6,
  max_tokens: 1024,
  messages: [{ role: "user", content: "Extract the lead: #{lead}" }],
  output_config: { format: ContactInfo }
)

contact = message.parsed_output
```

In the Claude Ruby SDK, those steps map to `Anthropic::BaseModel`, `Anthropic::Client.new`, `client.messages.create`, and `message.parsed_output`.